Someone on the team behind a crossword-clue generator asks whether swapping in Claude Opus 5.6 is only a matter of editing the model ID. On Claude Models on Google Cloud (Google managed), a retention rule comes with that model. Claude Opus 5.6 is one of the Covered Models, a group that requires 30-day data retention unless you qualify to use them with zero data retention.

For Claude Opus 5.6, the way to satisfy the requirement is to turn on data sharing. The team should know what that setting does before agreeing to it: Anthropic gets access to the prompts sent to this model and to the responses it returns. The only way around the 30-day requirement is qualifying for zero data retention, and your account team is the one to ask whether you do.